# How to import a Claude Tag Slack workspace and read its `sources.reply_mode` attributes

These steps apply to the `anthropic_beta_claude_tag_slack_workspace` resource in the Anthropic Terraform provider, which is beta pre-release software. The resource represents a Slack workspace that your organization has connected, itself or through its Slack Enterprise Grid.

**1. Import the workspace.** The resource supports `terraform import`, for example:

```shell
terraform import anthropic_beta_claude_tag_slack_workspace.example_beta_claude_tag_slack_workspace '<id>'
```

**2. Run a plan before the first apply.** A workspace can already store settings, for example from claude.ai. The first apply clears any stored `enabled`, `instructions`, `model`, `environment_id` and `guest_policy` that the resource's `settings` leaves out, and a cleared value cannot be restored. Importing and then running a plan shows what is stored. To keep a setting, add it to `settings`.

**3. Know the shape of `sources.reply_mode`.** Its six nested schemas are `slack_workspace`, `slack_parent_channel`, `slack_grid_channel`, `slack_channel`, `slack_default` and `default`. The last two have no listed attributes, and everything listed for the first four is read-only.

**4. Go one level deeper for `slack_grid_channel`.** This schema has a read-only `slack` attribute that contains Slack's own identifiers for the channel under another workspace. Read `sources.reply_mode.slack_grid_channel.slack.channel_id` for the channel, a String that begins with `C` or `G`, such as `C0456EFGH`. Read `sources.reply_mode.slack_grid_channel.slack.workspace_id` for the workspace that the channel is in, a String that begins with `T`, such as `T0123ABCD`.